**Per-turn tuning that leaves thinking valid**

A chat app on Claude Opus 5.6 wants short, low-effort replies for small talk and longer ones for hard questions, all in one conversation that sends thinking blocks back. Will the adjustments fail the prefix check, which invalidates thinking when the content before it changes? They won't, provided `system`, `tools`, and earlier messages stay the same, because the Claude API compares nothing else. The settings that may vary without counting include `effort`, `max_tokens`, `tool_choice`, `metadata`, `model`, and `thinking.display`.